**Q: I'm new to pitch books. What is the opening slide of a strip profile supposed to achieve, and how is it arranged?**

A strip profile is a dense company profile, and Anthropic's fsi-strip-profile skill (in the investment-banking plugin of the anthropics/financial-services repository) says its first page must pass a "30-second comprehension test" for a busy executive.

At the top sits a title in the form "Company Name (Ticker)", placed at x=0.3, y=0.2 with width 9.4 and height 0.35, all in inches. The skill's PptxGenJS example is:

```javascript
slide.addText('Tesla, Inc. (TSLA)', { x: 0.3, y: 0.2, w: 9.4, h: 0.35, fontSize: 18, bold: true });
```

Beneath the title, a four-quadrant layout runs from y=0.6 to y=7.2 on the 7.5-inch-tall slide.